When an automation job calls the Admin API or the Compliance API with a key that covers just one organization, its public address has to be among the IP ranges that the organization allows. This is true for Claude Platform and Claude Enterprise organizations alike. In a Claude Platform organization, someone opening the Claude Console UI from an unlisted network is restricted as well. All of these restrictions come from the organization's IP allowlist, a beta feature, once it is turned on.